**Profilers and AI tools compared**

A profiler measures where a running application spends its time. Anthropic's article "Optimize code performance quickly" (October 6, 2025) sets such tools beside AI tools like Claude and assigns each a different job.

| | Traditional profilers | Claude |
|---|---|---|
| Tools named | Chrome DevTools, New Relic, Datadog | Claude.ai (web interface), Claude Code (agentic terminal coding tool) |
| How a bottleneck is found | Examining flame graphs and CPU hotspots | Pasting suspicious functions into Claude.ai for immediate analysis, or having Claude Code scan the entire codebase |
| What the developer learns | Where time is spent | Why specific code is slow, with concrete optimizations suggested |

Flame graphs are charts of the time taken by function calls, and CPU hotspots are the parts of the code that use the most processor time. The limit the article sees in profilers is that this evidence points to slow code without explaining why the code is inefficient.

The article does not treat the two columns as rivals. It recommends using both approaches together for best results: Chrome DevTools or Datadog help identify hot spots in production environments, and Claude supplies the explanation and the suggested changes.

On the question of order, the article puts Claude.ai first. A quick check there can establish whether a performance issue is algorithmic, structural, or configuration-related before any effort goes into setting up a complex profiling environment.